**Q: We never turned on any extension restrictions for our Claude Team organization. I still have to add ToolUniverse for everyone as the owner, right?**

No. Adding ToolUniverse for the team is the procedure for organizations that use the Desktop Extension Allowlist, the setting that restricts which desktop extensions users can access. On Team and Enterprise plans, you can check its state at Admin settings > Connectors on the "Desktop" tab. If "Allowlist" is toggled off, every user in the organization can already reach the Desktop Extension directory. They install ToolUniverse the way individual users do: download the Claude Desktop App, open Settings > Extensions, click "Browse extensions", pick "ToolUniverse" and click "Install".